**Q: I'm starting a new cost dashboard for our Claude Enterprise organization. A colleague says `cost_report` is the current endpoint to build on. Is that right?**

No, that advice is out of date. `GET /v1/organizations/analytics/cost_report`, the Claude API endpoint called Get Cost Over Time, is one of the legacy Claude Enterprise usage and cost reports. For a new integration such as your dashboard, call `GET /v1/organizations/analytics/cost`, which belongs to the Usage and Cost Analytics API.

The two paths look alike, so check the ending: `/cost_report` is the legacy report, and `/cost` is the one recommended for new work. If your team already has code calling the legacy report, Anthropic's guide "Migrate from the Claude Enterprise usage and cost reports" covers moving it.